# Troubleshooting: Claude Desktop on Windows ignores its policy

**Symptom.** A Group Policy Object or Intune configuration profile has written Claude Desktop settings to the registry, but the app doesn't use some or all of them.

**Background.** Claude Desktop ranks machine policy at `HKLM\SOFTWARE\Policies\Claude` first, user policy at `HKCU\SOFTWARE\Policies\Claude` second, and local user configuration in `%LOCALAPPDATA%\Claude-3p\configLibrary\` last.

**Check 1: is machine policy hiding user policy?** The app never combines the two hives. As soon as machine policy is present, everything in `HKCU\SOFTWARE\Policies\Claude` is disregarded. Look directly under `HKLM\SOFTWARE\Policies\Claude` for any value of type `REG_SZ`, `REG_EXPAND_SZ`, or `REG_DWORD`. An empty string counts as present, and so does the key's unnamed default value when it has been set.

**Check 2: are the values in a subkey?** Some ADMX-based and Policy CSP tooling nests values one or more keys below the policy key. Claude Desktop never reads values from a subkey. They have to sit directly under `HKLM\SOFTWARE\Policies\Claude` or `HKCU\SOFTWARE\Policies\Claude`.

**Check 3: are the value types readable?** Open the app's log, or `managed-config.txt` in the diagnostic report. Both carry a warning for each configuration key that was written as `REG_QWORD`, `REG_MULTI_SZ`, or `REG_BINARY`. Rewrite each flagged key in a registry value type that the app reads.

**Check 4: is there a `REG_EXPAND_SZ` value?** Avoid this type. One such value under `HKLM` is enough to switch off user policy, yet it supplies no configuration, so a device can lose its `HKCU` settings and gain nothing from `HKLM`.